A team upgrading from Claude Fable 5.1 to Claude Fable 5.2 or Claude Mythos 5.2 should set its old token-spending values aside and test the levels again on its own evals. If quality survives at `medium` or `low`, stepping down is justified. If the hardest long-running coding and agentic jobs show a measured improvement at `xhigh`, stepping up is justified, though such gains are uneven and task-dependent. The baseline for this effort sweep is `high` effort, where most of the capability gain is already present.